With the Claude Tag API, an organization's own software takes over the configuration of Claude Tag, which is Claude serving as a teammate in Slack. The API changes settings for Slack channels and workspaces, audits them, and controls what Claude can access there. This removes manual setup, for instance where each new project opens a channel and Claude needs different instructions in each one. The API is in beta, and access is limited to Claude Enterprise organizations.